A greeting-card startup has Claude write condolence messages and return them as JSON with an occasion label. On a tight budget, the developer grades warmth by searching each message for "sorry" or "thinking of you". Stiff messages containing those words pass, and moving ones without them fail.

The rule for choosing a grader in a Claude app eval has two halves. Pick the cheapest method that genuinely measures what matters, but don't let cost push toward a programmatic check for a property that needs judgment.

The first half covers the structured parts. Whether the JSON validates against its schema, and whether the label is the expected one from a fixed set, are deterministic checks that cost nothing. The second half covers warmth: a substring search measures phrasing, not tone. That property goes to a judge, for example a pairwise blind comparison that picks the better of the current and baseline messages, optionally against a short rubric.